Keeping the same client ID after the authorization server changes, without registering again, is possible for some MCP (Model Context Protocol) clients under revision `2026-07-28`. It works because their ID is an HTTPS URL that the client hosts itself, and the authorization server resolves that URL on demand. Credentials from pre-registration or Dynamic Client Registration lack this portability and are bound to the issuing server. The mechanism providing portable IDs is Client ID Metadata Documents.